Every request from a crossword-construction tool began failing once its maker let Claude Haiku 5.5 ask Claude Opus 5.6 for grid strategy. The pairing is valid, and Haiku 5.5 still writes the clues, so the failure looked mysterious.

The cause is data retention. With the beta advisor tool (`advisor_20260301` on the Messages API), an executor model does the work and an advisor model supplies guidance. Claude Opus 5.6 is a Covered Model, and Covered Models require 30-day data retention unless the organization qualifies to use them with zero data retention. That requirement holds when the Covered Model is only the advisor. If the organization or workspace doesn't meet it, the request fails. The maker can meet the requirement or switch the tool's `model` to `claude-opus-5-5`, since Claude Opus 5.5 isn't a Covered Model and can advise Claude Haiku 5.5.